**Q: An internal snippet appends the multiagent config to the `tools` array, next to `agent_toolset_20260401`. Is that how Claude Managed Agents expects it?**

No, that snippet has it at the wrong level. `multiagent` isn't a tool and never goes in `tools[]`. It is a top-level field of `agents.create()` and `agents.update()`, a sibling of `name`, `model`, `system` and `tools`. With the Python SDK (beta):

```python
lead = client.beta.agents.create(
    name="Research lead",
    model="claude-opus-5-6",
    system="Delegate source reading to the reader. For hundreds of documents, start a workflow run.",
    tools=[{"type": "agent_toolset_20260401"}],
    multiagent={
        "type": "multiagent_20261001",
        "subagents": {"type": "enabled", "predefined_agents": [reader.id]},
        "workflows": {"type": "enabled"},
    },
)
```

The field turns this agent into a coordinator, and `predefined_agents` is its roster of agents to delegate to. On Amazon Bedrock, the field accepts only the older `coordinator` type.